**Classifier results** is a part of Claude's comment on a GitHub pull request that uses Claude Approvals, the check that reports who still has to approve. Open it to see the state of each classifier run and the reason that an answer is missing. Reasons include a run that reached its budget and a run that had more to read than one run can handle. After that, read the title of the **Claude Approvals** check, since titles about a classifier have their own next steps.